A curious backend developer notices that the long string at the end of a roles response looks decodable. He plans to unpack it, change whatever is inside and build his own values to jump ahead in the list.

That plan is unsafe with the List Compliance Roles endpoint of the Claude Compliance API (`GET /v1/compliance/organizations/{org_uuid}/roles`). The string in `next_page` is a pagination token, a marker for fetching the next page of results. Clients should treat it as opaque and not parse or interpret it, because its format may change without notice. The correct use is to copy it from the previous response into the optional `page` query parameter:

```bash
curl -G https://api.anthropic.com/v1/compliance/organizations/$ORG_UUID/roles \
    --data-urlencode "page=$NEXT_PAGE" \
    -H 'anthropic-version: 2026-10-21' \
    -H "Authorization: Bearer $ANTHROPIC_COMPLIANCE_API_KEY"
```

Here `$NEXT_PAGE` holds the previous response's `next_page` value, unchanged.